**How to stub the Claude Skills API for integration tests**

A test double for the Claude Skills API needs eight handlers spread over four paths. Four operations act on skills and four act on the versions kept under a skill.

1. Register the outer collection, `/v1/skills`. A `POST` there is CreateSkill and a `GET` is ListSkills.
2. Register the inner collection, `/v1/skills/{skill_id}/versions`, with the same pair of methods: `POST` for CreateVersion and `GET` for ListVersions.
3. Add the path for a single skill, `/v1/skills/{skill_id}`. It answers `GET` (GetSkill) and `DELETE` (DeleteSkill).
4. Add the path for a single version, `/v1/skills/{skill_id}/versions/{version}`, which answers `GET` (GetVersion) and `DELETE` (DeleteVersion).

Written as a Python lookup table, the routing looks like this:

```python
ROUTES = {
    ("POST", "/v1/skills"): "CreateSkill",
    ("GET", "/v1/skills"): "ListSkills",
    ("GET", "/v1/skills/{skill_id}"): "GetSkill",
    ("DELETE", "/v1/skills/{skill_id}"): "DeleteSkill",
    ("POST", "/v1/skills/{skill_id}/versions"): "CreateVersion",
    ("GET", "/v1/skills/{skill_id}/versions"): "ListVersions",
    ("GET", "/v1/skills/{skill_id}/versions/{version}"): "GetVersion",
    ("DELETE", "/v1/skills/{skill_id}/versions/{version}"): "DeleteVersion",
}
```

5. Decide which headers the stub checks. Every endpoint requires an `anthropic-version` header (for example `2026-10-21`) and an API key, sent either in `x-api-key` or as `Authorization: Bearer <key>`, so the stub can insist on both.
6. Leave out any check for `anthropic-beta`. The Skills API has left beta, as has the Files API at `/v1/files`, and neither needs a beta header. A stub copied from Claude Managed Agents tests may still demand one, because Managed Agents endpoints do require it. Such a stub would reject valid skill requests.